When choosing how to give Claude more context, the useful question is whether the material is something Claude should look up or something Claude should carry out. Material to be consulted, for instance a set of research documents, is knowledge, and storing knowledge for Claude to reference is the job of a Claude project. A procedure to be run, for instance a compliance checklist, is a process, and defining processes for Claude to execute is the job of a Claude Skill.